The Mollie MCP server's tool list in the Claude marketplace goes beyond payments, subscriptions, balances and invoices. It also includes `CreateWebhook`, `GetOrganizationDetails` and `GetClientDocs`. Like the other entries, these three are part of the toolkit that, according to the listing, the server builds from the Mollie API for AI agents to use.